React Native, Electron and Unreal Engine versions of the Zoom Meeting SDK are all described as wrappers by the Zoom plugin's `build-zoom-meeting-sdk-app` skill. The React Native SDK is an iOS/Android wrapper. The Electron SDK is a desktop wrapper with module controllers and raw data. The Unreal Engine option is a C++/Blueprint wrapper, and its reference map, `unreal/references/unreal-reference-map.md`, includes version-lag notes.